**`PermissionDeniedException`, `PermissionDeniedError` and the 401 classes**

`PermissionDeniedException` stands for a Claude API 403 in both the Java and PHP SDKs, and `PermissionDeniedError` is the Ruby name. A 403 typically means the API key lacks permission for the resource. The 401 class, raised for credential problems such as a revoked key, is spelled three ways: `UnauthorizedException` in Java, `AuthenticationException` in PHP and `AuthenticationError` in Ruby.

```java
try {
    // Claude API call
} catch (UnauthorizedException e) {
    // 401
} catch (PermissionDeniedException e) {
    // 403
}
```